Computer use on Claude Opus 4.8, the capability where the model operates a computer from screen images, works across a range of resolutions. The maximum is 2576px / 3.75MP (megapixels). Anthropic's internal computer use testing shows that images sent at 1080p provide a good balance between performance and cost. The capability is supported through the `computer_toolset_20260801` toolset and the `computer_20251124` tool version.